**Four terms in Resumable Messages, defined**

*Pause.* Resumable Messages is a beta feature of the Claude API, with the beta header `resumption-2026-10-08`. A request that enables it can return a paused response, for example at `max_tokens` or the server timeout, and the developer can then resume the turn. Streamed and non-streamed requests can both pause.

*Resumption token.* This is the value in `stop_details.resumption` that makes a resume possible. It arrives in this shape:

```json
{"type": "available", "token": "..."}
```

In a stream, the token is carried by the `message_delta` event. Tokens have limits of two kinds: a lifetime, and a size.

*Stop with no token.* Some responses stop at `max_tokens`, `server_timeout` or `pause_turn` while `stop_details.resumption` has another type, such as `unavailable`. More types can be added later, so client code tests for `available` directly. A missing token doesn't strand the turn, because a separate way to continue it exists.

*Fallback.* When a response ends with the stop reason `refusal`, its tool calls must not be run, and a different model can take over the refused turn. The resumption type `available_on_other_model` appears at a refusal.

The beta is offered on the Claude API, Claude Platform on AWS, Microsoft Foundry, Claude Models on Google Cloud (Anthropic managed and Google managed) and Amazon Bedrock. It is not available in AWS GovCloud, and on `bedrock-runtime` it works through InvokeModel only, not Converse.